**Using Bedrock, Foundry or Vertex from PHP**

An application written in PHP that targets Bedrock, Foundry or Vertex has a client for each platform in Anthropic's PHP SDK. The three clients share a single origin: they were introduced together on 2026-02-19 in version 0.6.0 of `anthropic-sdk-php`. API key authentication for Bedrock came separately, in version 0.9.0 on 2026-04-01.